How a generated Word document gets saved depends on where the JavaScript runs. Node.js code turns the document into a buffer and writes it to disk:

```javascript
Packer.toBuffer(doc).then(buffer => fs.writeFileSync("doc.docx", buffer));
```

Browser code asks for a blob instead and adds its own download logic:

```javascript
Packer.toBlob(doc).then(blob => { /* download logic */ });
```

In both cases `doc` was built first with `new Document({ sections: [{ children: [/* content */] }] })`. These calls belong to the `docx` library and appear in docx-js.md, the tutorial in the docx skill of Anthropic's Resume Generator demo.